Notes from a planning meeting at a crossword-hint startup list three wishes for its Go service: run shared code around every request to Claude, send traffic through an HTTP client that the team builds itself, and get more visibility into a call that misbehaves. Someone suggests forking the library.

The Anthropic Go SDK has an option in its `option` package for each wish. Request middleware is attached with `option.WithMiddleware`. The default `http.Client` is replaced with `option.WithHTTPClient`. While debugging, the request option `option.WithDebugLog(nil)` might be helpful. Options can be supplied to the client or to an individual request.

```go
client := anthropic.NewClient(
	option.WithHTTPClient(&http.Client{}),
)

message, err := client.Messages.New(ctx, params, option.WithDebugLog(nil))
```

The variable `ctx` holds a context and `params` holds an `anthropic.MessageNewParams` value. Anthropic's "SDK middleware" guide explains middleware and client replacement in detail.